**One minute between a new issuer and its first certificate**

Allow 1 minute after a certificate authority (CA) has been added to an MCP tunnel in Claude Enterprise before you deploy a server certificate that it issued. The delay covers the time that a new CA can take to apply. Deploying first and adding the CA afterwards doesn't work either: until the issuing CA is active on the tunnel, requests fail. Both rules are part of the task of adding a CA to a tunnel that uses your own certificates.